Claude Models on Google Cloud (Anthropic managed) assigns each Agent Skill, a package of instructions and resources for Claude, to one workspace. That assignment is not an access boundary. An IAM role applies to every workspace in the Google Cloud project, so workspaces don't separate who can read, use or manage Skills. To keep access separate, use separate Google Cloud projects.